**Q: Which manifest settings switch Claude for Microsoft 365 to Entra sign-in for Microsoft Foundry, and what happens if an API key still gets delivered?**

Keyless sign-in on Foundry direct needs five parameters in the add-in's manifest URL, and no `azure_api_key`:

| Parameter | Value |
| - | - |
| `azure_resource_name` | Your Foundry resource name |
| `entra_sso` | `1` |
| `graph_client_id` | The application (client) ID of your Entra app registration |
| `entra_scope` | `https://cognitiveservices.azure.com/.default` |
| `gateway_auth_source` | `entra` |

Once `gateway_auth_source=entra` is set, the add-in ignores any `azure_api_key` it receives, since the administrator chose keyless sign-in. Users who connected with the API key before the change are an exception: they keep that connection, and the add-in keeps sending their stored key, until they log out.